**How does an MCP server tell a client how long it can hold on to the prompt list?**

It sets `ttlMs`. The Model Context Protocol (MCP) specification 2026-07-28 makes this number a required field of `ListPromptsResult`, the result of a `prompts/list` request. The value is a duration in milliseconds, not seconds, and it is a hint: the client MAY cache the response for that long before fetching it again. If you know HTTP caching, the semantics are analogous to the max-age directive of Cache-Control. For instance, `"ttlMs": 600000` suggests that the client can keep the list for 600,000 milliseconds, which is ten minutes.